**`items.sources.reply_mode`**

`items.sources.reply_mode` is a read-only attribute of the `anthropic_beta_claude_tag_slack_workspaces` data source in the Anthropic Terraform provider, which is in public beta. It names the settings level that `reply_mode`, the setting for how Claude takes part in a channel, comes from. That level is the channel when the channel stores a reply mode. With `include_inherited=true` and no stored mode, the level is `default`.

```hcl
data "anthropic_beta_claude_tag_slack_workspaces" "all" {
  include_inherited = true
}

output "reply_mode_sources" {
  value = data.anthropic_beta_claude_tag_slack_workspaces.all.items[*].sources.reply_mode
}
```